**Q: In what order should I call the `ZoomMtg` functions to get a user into a meeting on a web page?**

For Client View, the full-page mode of the Zoom Meeting SDK, the `build-zoom-meeting-sdk-app` skill in the Zoom plugin (anthropics/knowledge-work-plugins) shows this sequence: `ZoomMtg.preLoadWasm()`, then `ZoomMtg.prepareWebSDK()`, then `ZoomMtg.init()`. The call to `ZoomMtg.join()` goes inside init's `success` callback. Init receives `leaveUrl: window.location.href`, `patchJsMedia: true` and `disableCORP: !window.crossOriginIsolated`.

```javascript
ZoomMtg.preLoadWasm();
ZoomMtg.prepareWebSDK();

ZoomMtg.init({
  leaveUrl: window.location.href,
  patchJsMedia: true,
  disableCORP: !window.crossOriginIsolated,
  success: function() {
    ZoomMtg.join({
      sdkKey: 'YOUR_SDK_KEY',
      signature: 'YOUR_SIGNATURE',  // Generate server-side!
      meetingNumber: 'MEETING_NUMBER',
      userName: 'User Name',
      passWord: '',
      success: function(res) { console.log('Joined'); },
      error: function(err) { console.error(err); }
    });
  },
  error: function(err) { console.error(err); }
});
```